**Q: I just joined as product counsel and I'm about to set up the product-legal plugin from Anthropic's claude-for-legal repository. What company background will it want to write down?**

The practice profile, the configuration file written by the cold-start-interview skill, keeps this under "Who we are". It records the product, whether the company is consumer or B2B, who regulates it, its international regions, and any consent decrees or active matters. Company stage, jurisdiction footprint and investor-driven risk overlays (board reporting, D&O constraints, public-company disclosure gating) also go there.

Three entries capture judgment. Risk appetite is noted as conservative, middle or aggressive, plus any category-specific deviations. "What keeps us up at night" is written in your own words. The final entry is the question the GC (general counsel) always asks.